**Restarting Claude Desktop after a design system list change**

The list of organization design systems in Claude Desktop on third-party (3P) names the brand plugins that an admin offers for designs and slides. It is set in the **Design systems** row of the Enterprise Admin Console or in the `artifactsDesignSystemPlugins` key for MDM and bootstrap servers. A change to this list doesn't show up in a running app. Users see the new list once they restart Claude Desktop.